**Q: We're putting together our own agent workflows. My impression is that CodeRabbit's "Plan First, Ship Faster" webinar has something we could apply ourselves, beyond a tour of their system. True?**

That impression is right. "Plan First, Ship Faster: How CodeRabbit Built Agent Orchestration on Claude" offers builders a practical framework for building orchestration patterns into their own agent workflows, and its page on claude.com lists that framework among the things viewers will learn. In CodeRabbit's case, orchestration means a layer on Claude that turns vague requirements into structured, reviewable plans before coding agents begin executing. The webinar is available on demand, and David Loker, VP of AI at CodeRabbit, covers both how that system works and what builders can learn from the architecture.